# Comparison: four kinds of change and how each reaches a live Claude conversation

Preserved thinking on the Claude API keeps replayed `thinking` blocks valid while the conversation before them is unchanged. For a conversation already running, that means sending the `system` and `tools` of its last successful request, and its opening message as last sent. The table sorts the changes a team may want to ship.

| Change | Running conversations | Earlier thinking |
|---|---|---|
| Routine new `system` or `tools` | Not applied; only new conversations get it | Kept |
| Tool removed for safety | Appended `tool_removal` block | History only grows |
| Instruction changed for safety | Appended system message | History only grows |
| Secret, injected text or personal data in `system` or `tools` that must be deleted | Removed from `system` and `tools` | All thinking blocks deleted |

The first row is the default. Releasing new prompt or tool content counts as a change in every open conversation, so each one stays on its own version.

Rows two and three exist because safety cannot wait for old conversations to end. Appending delivers the removal or the new instruction while the content sent earlier stays in place.

The last row gives up the thinking on purpose. Content that must be deleted may not keep being sent, and a thinking block can repeat the text in a form that the harness cannot read or edit.

One further case sits outside the table. Taking a file out of the opening message or out of `system` is the exception to keeping those as last sent, and it invalidates all of the conversation's earlier thinking. A harness that makes the move deletes the earlier `thinking` and `redacted_thinking` blocks once, between tool rounds.